**STS endpoint used by `assume_role`**

With `assume_role` set on an Amazon Bedrock upstream (Claude Code v2.1.281 or later), the Claude apps gateway calls the regional STS endpoint `sts.<region>.amazonaws.com`, and its network must be able to reach that host. To use the FIPS endpoint for STS, set this variable in the gateway's environment rather than `use_fips_endpoint` in an AWS config file:

```bash
AWS_USE_FIPS_ENDPOINT=true
```

The variable doesn't move Bedrock model requests, which need the upstream's `base_url` changed.